**How far each action reaches when you offer ZDR on Amazon Bedrock**

Some companies can offer zero data retention (ZDR) to their eligible business customers, called end customers. On Amazon Bedrock, setup for an AWS account without ZDR begins with five steps in a fixed order: request access in AWS, link the account and accept the terms, check and mark eligible end customers while moving everyone else's traffic out, opt in, and then check the models and set the retention mode. These steps differ in scope.

*The access request is per account.* You make it once for each AWS account, when the admin who accepts the terms is ready. Repeating it in every region is unnecessary.

*Accepting the terms can reach beyond Bedrock.* When the chosen Anthropic organization has Legacy ZDR and also serves end customers on Claude Platform, acceptance turns on ZDR there as well, for every workspace without 30-day retention. Separate that traffic before anyone accepts.

*Opting in covers the whole account.* From then on, ZDR applies to everything the account sends to the models in AWS's program, which might not include every model your terms cover. End customers who aren't eligible and your company's own usage belong in another account that stays out of the program. An account already serving end customers with Enterprise Frontier Safeguards is the wrong pick for ZDR.

*The retention mode is per region.* Setting it to `none` makes Amazon Bedrock block any model that would store requests or responses. Set it in each region you use, only in accounts that have ZDR, and only after checking your models. Leave the mode alone and contact your Anthropic account team if the account or project serves Claude Fable, which `none` can block. Ask the team first if the account or a project is set up for Enterprise Frontier Safeguards.